Picture two agents built on Claude Platform, one using a Claude 4.5 model and the other using a later generation. They reason under different modes without the developer choosing either. The agent on the newer model gets adaptive thinking. The agent on the Claude 4.5 model gets manual thinking, which works against a token budget that is set by the platform and stays fixed. This split by model generation is how Managed Agents handles thinking, and it offers effort in place of a `budget_tokens` value.